Approving the wrong pending rule in the claude-quickstarts `openshell-policy/` demo can cost a session its worker: the sandbox stops proving inside the signed ceiling, and the session's next work item gets no worker. The risky rules are those that set `tls: skip` or `allowed_ips`, or that give a `protocol` but omit `enforcement: enforce`. Such a rule should be turned down, with a reason, through `openshell rule reject`, which lets the agent resubmit it with `enforcement: enforce`. These proposals can be recognized by the code `unenforced_rule`, or by `unproven` together with `without enforced inspection`.